The `mining` skill is a file at agent-battle/skills/mining/SKILL.md in Anthropic's anthropics/cwc-workshops GitHub repository. It is part of Agent Battle, a 45-minute workshop demo on Claude Managed Agents in which a participant configures an agent that drives a Minecraft bot to mine diamonds. The skill's frontmatter, the block of fields at the top of the file, reads:

```
---
name: mining
description: Where diamonds spawn in Minecraft 1.20.
---
```